# Bug report: Google add-in sessions counted as Microsoft 365

**Component.** A Python script that groups Compliance API local sessions (from `/v1/compliance/apps/sessions/local`, available to Claude Enterprise organizations) by `product_surface`, the response value that identifies the product.

**Observed.** The Microsoft 365 total includes Google Sheets sessions, and Claude Science sessions fall under "other".

```python
def group(surface):
    if surface.startswith("office_agents"):
        return "Microsoft 365"
    return "other"
```

**Cause.** The `office_agents` prefix is shared by two products. Claude for Microsoft 365 (the add-ins for Excel, PowerPoint, Word, and Outlook, in the desktop or web apps) uses it, and so do the Claude add-ins for Google Docs, Google Sheets, and Google Slides. A value of `office_agents` with no suffix can come from either product and does not reveal the app. The script also has no branch for `claude_science`, the value for the Claude Science desktop app running on the user's machine.

**Fix.**

```python
MICROSOFT = {
    "office_agents/excel",
    "office_agents/powerpoint",
    "office_agents/word",
    "office_agents/outlook",
}
GOOGLE = {
    "office_agents/google_docs",
    "office_agents/google_sheets",
    "office_agents/google_slides",
}

def group(surface):
    if surface in MICROSOFT:
        return "Microsoft 365"
    if surface in GOOGLE:
        return "Google add-ins (beta)"
    if surface == "office_agents":
        return "Office add-in, app unknown"
    if surface == "claude_science":
        return "Claude Science (beta)"
    return "other"
```

**Why the labels mention beta.** All of these sessions arrive through the local family, but their coverage status differs. Claude for Microsoft 365 coverage is stable, while coverage of the Google add-ins and of Claude Science is in beta. Marking the beta groups lets readers of the report tell the two apart.